An interactive-fiction site runs its stories on Claude Fable 5.2 through raw HTTP. When safety classifiers decline a request, the developer's script notices `stop_reason: "refusal"` and resends everything to a second model by hand. She wants the Claude API to do that rerun itself.

Refusal fallbacks do this: on a policy decline, the API reruns the request on a fallback model inside the same call. They are a beta feature, and any request using a beta feature must carry the `anthropic-beta` header, whose value holds beta feature IDs. She sends it along with the `fallbacks` parameter:

```bash
curl https://api.anthropic.com/v1/messages \
  -H "Content-Type: application/json" \
  -H "x-api-key: $ANTHROPIC_API_KEY" \
  -H "anthropic-version: 2026-10-21" \
  -H "anthropic-beta: server-side-fallback-2026-07-01" \
  -d '{
    "model": "claude-fable-5-2",
    "max_tokens": 16000,
    "fallbacks": [{"model": "claude-opus-4-8"}],
    "messages": [{"role": "user", "content": "Continue the story."}]
  }'
```

The Batches API rejects `fallbacks`. The parameter is unavailable on Amazon Bedrock, Vertex AI and Microsoft Foundry, and it is not listed for Claude Platform on AWS.